**Q: Once my agent finishes its task in Claude Managed Agents, does the conversation record go away by itself, or does it stick around?**

It sticks around. In Claude Managed Agents, which is in beta, a session is a stateful resource, and its transcript persists until you delete it. Finishing the task doesn't remove the transcript, so removal is a step you take yourself.

For example, this Python SDK call creates a session from an existing agent and environment (the sandbox configuration the agent runs in):

```python
session = client.beta.sessions.create(
    agent=agent.id,
    environment_id=environment.id,
)
```

The transcript of that session remains until you delete it. If you start many sessions and don't want to keep all of their transcripts, include deletion in your workflow.